Two developers at a sports statistics site disagree about how to cut the cost of their weekly match recaps. Every request to the Claude API repeats the same long style guide, and no recap is needed until the next morning. One argues for exploiting the repetition, the other for exploiting the relaxed deadline, and both assume only one saving can apply.

They can have both. Prompt caching reduces costs for repeated context such as the style guide, and the Batch API suits tasks that aren't time-sensitive. On the Claude API, the Batch API discount and the prompt caching discount can be combined. One exception matters if they later rebuild on Claude Managed Agents: those sessions are stateful and interactive with no batch mode, so the Batch API discount doesn't apply there, though prompt caching multipliers do.